# What the growth-pulse Skill Is For

Anthropic's Small Business plugin, published in the GitHub repository anthropics/knowledge-work-plugins, is a set of skills, which are written instructions that tell Claude how to handle a particular business task. One of them, growth-pulse, exists to settle a single question for the owner of a small or medium business: is the growth engine actually working? To answer it, the skill draws on whatever tools are connected for five kinds of evidence: sales trend by channel, funnel conversion, campaign return, the best and worst performing products, and customer sentiment. It finishes with the three growth actions worth taking that week.

The skill has a counterpart. business-pulse covers the finance side, and growth-pulse is described as its growth-side twin. Questions about how marketing or sales is performing belong to growth-pulse, as do questions about whether a campaign paid off, where leads are coming from, why the pipeline is stalling, or which products are moving. Phrases such as "is my marketing working," "growth check," "how's the funnel," and "where should I put my money next month" are listed as cues. A question about one channel alone still calls for it.

Its design starts from a complaint that the skill attributes to owners: they pull numbers from three dashboards and then try to find the story themselves. For that reason the skill names the story, not the dashboards, as the thing to deliver, and fits the answer on one page.

Computing the five views is therefore not the end of the work. The skill states that "Five views on their own are still a dashboard" and instructs Claude to connect them, find the one sentence that explains the period, and put that sentence first.